**Q: Can someone walk me through a concrete case of Claude chaining tool calls? I'm new and the abstract explanations aren't landing.**

The Claude Academy course on Claude with Google Cloud's Vertex AI uses a date question:

1. The user asks, "What day is 103 days from today?"
2. Claude replies with a tool use block (a structured request to run a function) asking for `get_current_datetime`.
3. Your server calls that function and returns the result.
4. Claude still needs more information, so it requests `add_duration_to_datetime`.
5. Your server runs the second function and returns its result as well.
6. Claude now has enough to give the final answer.

That is two tool requests, one after the other, for a single question from the user.